A supplier bill entered twice in Xero leaves no trace in the bank feed until one copy is paid; before then it exists only as a pair of documents with status `AUTHORISED` (approved, unpaid). Looking for duplicates among bank lines would miss it. To catch such double entries, Anthropic's Small Business plugin points the duplicate scan at Xero's documents, the bills and invoices, in Step 4 of its month-end-prep skill.